Both `claude-haiku-4-5` and `claude-haiku-4-5-20251001` are exact model IDs for Claude Haiku 4.5. The first is its alias, the shorter form without a date, and is the one to use with the Claude API. The second is its full ID. No other current Claude model has such a pair, since the other 17 are listed only by alias. A Python SDK lookup through the Models API uses the alias like this:

```python
m = client.models.retrieve("claude-haiku-4-5")
m.display_name
```